Which of last month's Safety Cases ran out of time unanswered? In Anthropic's beta Safety Cases API (Compliance API), those are the closed cases whose `status.reason.type` is `window_ended`, meaning Anthropic had no valid response within 7 calendar days of `created_at`. Cases with `responded` are ones where Anthropic holds the answer, and `ended_by_anthropic` marks those Anthropic ended sooner. A report like this should accept unfamiliar reasons, since more can be added. If it reads Safety Case files from a cloud bucket instead, `status.reason` may be `null`, which the API never gives for a closed case.